Getting a rendered graph back from a remote Model Context Protocol (MCP) tool, both for Claude to see and for the application to display, takes a specific beta header on the Messages API request. Trust in the server comes first: its images go to Claude ahead of any inspection by application code and can carry text intended to steer the model. With a trusted server in place, send `mcp-client-2026-11-21` as the only MCP beta header for the MCP connector (beta). The API can still leave some images out.